**Q: This is my first notebook for Claude Cookbooks and I'm nervous about leaking my key. How am I supposed to get it into the code?**

Keep the key in your `.env` file and load it from there. The CLAUDE.md file in anthropics/claude-cookbooks sets two requirements for API keys. First, never commit `.env` files. Second, call `dotenv.load_dotenv()` and then read the key through `os.environ` or `os.getenv()`:

```python
import os
import dotenv

dotenv.load_dotenv()
api_key = os.getenv("ANTHROPIC_API_KEY")
```

Either way of reading the key is accepted, and the `load_dotenv()` call comes first in both. The `.env` file itself is created during setup with `cp .env.example .env`, after which you edit it to add your `ANTHROPIC_API_KEY`.